# Questions and answers: what an MCP client does when `ttlMs` expires

These answers follow Model Context Protocol (MCP) proposal SEP-2549, "TTL for List Results" (created 2026-04-09, status Final). It records the design as accepted, and the current MCP specification has the authoritative requirements. `ttlMs` is the time-to-live, in milliseconds, that a server returns with results such as `tools/list`.

**Does expiry start a request?**
Not by itself. The TTL is a freshness hint, and clients SHOULD NOT treat it as a polling interval that sets off automatic background refetches. The check happens at the moment the client needs the list, and a re-fetch follows only if the copy is stale.

**What does that look like in practice?**
Suppose `tools/list` returns `{ tools: [...], ttlMs: 300000 }`. The copy is fresh for 5 minutes. Needing the list 2 minutes later, the client reads its cache. When it needs the list again after the TTL has expired, it finds the copy stale and calls `tools/list`.

**Is polling forbidden?**
It is discouraged rather than banned. Implementations that choose to poll SHOULD apply jitter (random variation in timing) and backoff (longer waits between attempts).

**The copy is stale and the server can't be reached. Must the client fail?**
No. Clients MAY serve a stale response when errors occur during the re-fetch, with network issues and server downtime as typical causes. The TTL hints at how long the data can safely be relied on, and real-world conditions may call for flexibility. In the example, a client whose `tools/list` call fails at minute 6 may go on using the list it received at minute 0.